A reviewer going through a company's crypto books sees a token valued far from what she expected on one day and wonders where TRES Finance got the number.

When pricing looks wrong, the tres-report-advisor skill in the TRES Finance plugin for Claude Code recommends Asset Fiat Values, whose API type is `DAILY_ASSET_PRICING`. The report gives hourly asset pricing for a day, so she checks the hourly prices for that token on the relevant day.

The Price Source value deserves a look as well. If Price Source = "manual", someone overrode the price. The skill also notes that Asset Fiat Values covers a single 24-hour period, so pricing across several days requires multiple exports.